Last week someone changed the instructions of a property manager's lease-summary agent, and nobody can say what the old wording was. The developer wants such edits reviewed like code.

In Claude Managed Agents, agents and environments (sandbox configs) are version-controlled definitions: files synced with the `ant apply` command, using `ant` 2.18.0 or later. An agent file has YAML frontmatter, and its Markdown body is the system prompt.

```sh
ant apply --dry-run -v agents/lease-summary.md environments/lease-summary.yaml
ant apply agents/lease-summary.md environments/lease-summary.yaml
```

The first command prints the plan and changes nothing. The second asks, then creates, and rerunning it after an edit updates the resources. Name the files explicitly, because `.` or a directory also creates anything else that looks like a resource. An existing environment being reused gets no file.

The resulting IDs land in `claude-lock.json`. Commit it with the files, since without it the next `ant apply` creates duplicates.